**When did Claude Code get agent view, and is it a finished feature?**

Anthropic announced on May 11, 2026 that agent view was available in the Claude Code CLI, the command-line version of Claude Code. It was not presented as finished at that point. The changelog entry carried a Beta label, and the announcement described agent view as a research preview. The feature itself is a single screen for people who run several Claude Code sessions in parallel: it lists those sessions, shows which ones need the user, and works with sessions that have been sent to the background.